# Errata for a draft tutorial on the Claude API Java SDK

A draft tutorial on the Anthropic Java SDK was written from memory. Four passages need correcting.

**Passage 1** read tool arguments by calling `.input()` on a `ToolUseBlock`. That method is absent from the non-beta `ToolUseBlock`, and from `ServerToolUseBlock` too. Replace it with `._input().convert(Map.class)` for a map, or `._input().convert(MyInput.class)` for a typed object. State the condition on the typed form: `MyInput` is a record, or its fields are annotated with `@JsonProperty`. Readers on the beta endpoint can be told that `BetaToolUseBlock` offers `.input(MyInput.class)`.

**Passage 2** configured context editing, a beta feature, by chaining `.inputTokensTrigger(N)` onto the edit builder. No such method exists. The tutorial should construct a `BetaInputTokensTrigger` first and then pass it to the builder of the edit. The `javap` output for the edit and trigger classes gives the exact setter names.

**Passage 3** showed the non-beta tool search tool with an empty builder. The form to print sets the type constant:

```java
.addTool(ToolSearchToolRegex20251119.builder()
    .type(ToolSearchToolRegex20251119.Type.TOOL_SEARCH_TOOL_REGEX_20251119)
    .build())
```

**Passage 4** collected generated files from a non-beta response and inspected one kind of result block. There are two to check. The first path begins at `block.bashCodeExecutionToolResult()`; calling its result `r`, it continues with `r.content().bashCodeExecutionResultBlock()` and then `.content()`, and every entry there has a `.fileId()`. The second accessor, which the draft left out, is `block.codeExecutionToolResult()`.